**Q: Where's the IDE auto-connect toggle in Claude Code's `/config`? Also, can I flip it for just one session?**

Look for **Auto-connect to IDE (external terminal)**. That entry corresponds to the global config key `autoConnectIde` in `~/.claude.json`, which makes Claude Code connect to a running IDE when started from an external terminal. It appears in `/config` when Claude Code is running outside a VS Code or JetBrains terminal, so open `/config` from an external terminal to find it.

For a single session, use `CLAUDE_CODE_AUTO_CONNECT_IDE`. This override takes precedence over `autoConnectIde` in either direction: it can turn auto-connect on when the key is `false`, or off when the key is `true`.